**Q: So I've got a query result in Allium Explorer and it's a wall of rows. I'd love a sankey, or maybe a treemap. Which part of the Allium plugin for Claude handles that?**

A: That is the job of `explorer-visuals`, the component of the Allium plugin that attaches charts to Allium Explorer queries. Both formats you mention appear in its description, which says to use it when the user wants a chart, graph, pie, table, map, sankey, treemap or value card on a query result. The visual is attached to the query itself. Laying out a whole dashboard from Explorer queries belongs to a different component, `dashboard-design`.